**Decision guide: which form of Claude prompt caching fits your application?**

Prompt caching saves time and money by reusing a prompt prefix that the API processed recently. Work through these questions to pick a setup.

*Which product are you building on?* With Managed Agents there is nothing to enable. Caching is always on, entries have a 5-minute lifetime by default, and the session's usage shows cache reads and writes. With the Messages API you must opt in through `cache_control`.

*Does your workload suit caching?* Good candidates are long multi-turn conversations, prompts packed with examples, requests that include a lot of background material, and tasks repeated under the same instructions.

*Is the cached content a growing conversation?* Choose automatic caching. One `cache_control` field at the top level of the request makes the system put the breakpoint (the end of the cached prefix) on the last cacheable block and shift it forward turn after turn. It is the best fit when the message history should be cached without manual handling.

*Do you need to decide precisely what is cached?* Choose explicit cache breakpoints. Here you attach `cache_control` to individual content blocks yourself, which gives fine-grained control over the cached content.

*Where do you run Claude?* The feature is stable on each of these platforms:

* Claude API
* Amazon Bedrock, and Amazon Bedrock (bedrock-runtime)
* Claude Platform on AWS
* Claude Models on Google Cloud, in both the Anthropic managed and the Google managed form
* Microsoft Foundry